To get the server log of self-hosted Claude Managed Agents into an OpenTelemetry collector, you need release 0.20.0 rather than 0.18.0, which disregards the log export variable. Expect the exported lines to contain details that can identify people. The value that routes the log to the collector is `otlp`, and the variable that takes it is `OTEL_LOGS_EXPORTER`. Spell the value exactly, since anything besides `otlp`, `console`, or `none` keeps the 0.20.0 server from starting.